**Worked example: reading one graded iteration in Claude Managed Agents**

Suppose a Claude Managed Agents (beta) session received the outcome "Build a DCF model for Costco in .xlsx" along with a 12-criterion rubric. An outcome is a deliverable that an independent grader checks after each iteration of the agent's work. A client reading `sessions.events.stream` sees grading events mixed in with the normal `agent.*` and `session.*` traffic, and `sessions.events.list` returns the same types.

First comes `span.outcome_evaluation_start`, which signals that scoring has begun. It names the `outcome_id` and reports `iteration` 0, since iterations are 0-indexed.

While scoring continues, `span.outcome_evaluation_ongoing` acts as a heartbeat tagged with `outcome_id`. It confirms the grader is busy and reveals none of its reasoning.

The verdict then arrives:

```json
{
  "type": "span.outcome_evaluation_end",
  "id": "sevt_01jkl...",
  "outcome_evaluation_start_id": "sevt_01def...",
  "outcome_id": "outc_01a...",
  "result": "satisfied",
  "explanation": "All 12 criteria met: revenue projections use 5 years of historical data, ...",
  "iteration": 0,
  "usage": { "input_tokens": 2400, "output_tokens": 350, "cache_creation_input_tokens": 0, "cache_read_input_tokens": 1800 },
  "processed_at": "2026-03-25T14:03:00Z"
}
```

Here `outcome_evaluation_start_id` points back to the start event, and `explanation` summarizes the verdict. The four `usage` counters report 2400 input tokens, 350 output tokens, 0 cache creation input tokens and 1800 cache read input tokens.

Because the result is `satisfied` at iteration 0, the model passed on the first grading. Nothing further happens for this outcome, and the session moves to `idle`. Had the result been `needs_revision`, the agent would have begun another iteration.